List Skills is the Skills API operation on Claude Platform that lists skills rather than fetching a single one. Its request line is:

```
GET /v1/skills
```

The path stops at the base and has neither an `{id}` nor a `{version}` placeholder. Adding a skill ID to the end turns the request into Get Skill (`GET /v1/skills/{id}`), and switching the method to `POST` turns it into Create Skill.